Last month an operations manager saw an owner turn down a tool that the sales team wanted connected to Claude. Today his dashboard shows the same tool as waiting again, and he suspects that the decision was lost.

The dashboard reads `GET /v1/organizations/connector_requests` from the Connectors API, a beta for Claude Enterprise organizations only that requires the header `anthropic-beta: ce-connectors-2026-09-16`. It lists Connector Requests, each of which gathers members' asks for one connector in claude.ai's connector directory. The `status` field is `pending` while any member is waiting for a decision. Otherwise it reports the most recent decision, `approved` or `denied`, whether that was made through the Connectors API or by an owner in claude.ai.

A denial is therefore not a final state. When a member asks again after a decision, the same Connector Request returns to `pending`, so his dashboard should allow for that transition.